**Who does what when a Rust client for Claude uses OAuth client credentials**

With the Anthropic Rust SDK (beta), an application can send its own access tokens, for instance when requests pass through a gateway protected by the company's sign-in. The work divides between your code and the SDK's client.

**Your code describes the token endpoint.** Run `cargo add anyhow oauth2`, then set up an OAuth client for a client-credentials exchange, in which an ID and a secret are traded for a token.

```rust
let token_url = TokenUrl::new("https://auth.example.com/oauth/token".into())?;
let oauth = BasicClient::new(ClientId::new("my-client-id".into()))
    .set_client_secret(ClientSecret::new("my-client-secret".into()))
    .set_token_uri(token_url);
let http = reqwest::Client::builder()
    .redirect(redirect::Policy::none())
    .build()?;
```

Redirects are switched off on the HTTP client that makes the token request. That setting keeps the client secret from being forwarded to some other address.

**Your code fetches one token.** The builder's `credentials()` method receives an async function, written here as an `async move` closure:

```rust
let client = ClientBuilder::from_env()
    .base_url("https://gateway.example.com")
    .credentials(async move || {
        let request = oauth.exchange_client_credentials();
        let token = request.request_async(&http).await?;
        let access_token = AccessToken::new(token.access_token().secret());
        anyhow::Ok(match token.expires_in() {
            Some(lifetime) => access_token.expires_in(lifetime),
            None => access_token,
        })
    })
    .build()?;
```

The OAuth token's secret gets wrapped in an `AccessToken`, imported with `use anthropic::{ClientBuilder, credentials::AccessToken};`. When `token.expires_in()` holds a lifetime, the closure passes it along, and when it holds `None`, the plain `access_token` is returned.

**The SDK client handles reuse and renewal.** It keeps the fetched token in a cache. Two events prompt a refresh: the token nearing its expiry, and a 401 response.